Two colleagues at a translation agency both put documents into Claude projects. Marguerite consults her style guide many times a day. Devon opened his glossary once and never went back. Devon wonders why he sees so little effect on how long his messages last.

The difference comes from how caching works in the Claude apps. Content uploaded to a project is cached, and the cached portions count less against a plan's usage limits than new content when they are referenced again. The benefit therefore grows with reuse: each return to the same material adds to it. Marguerite's frequent questions about one guide gain the most.

For Devon, the practical move is to choose for projects the material that he will reference several times. Gaps matter too, since a cache expires after inactivity and the first message after a long break counts the content in full.